**Q: I'm sketching the UX for Linked billing. I figured the customer types their Claude login into a form on our settings page. Right?**

No, they sign in on Anthropic's side. Your product shows a "Link your Claude organization" button. When a user at the customer's company clicks it, the browser sends that click to your back end, and your back end redirects the browser to Claude's approval page on `auth.claude.com`. The person signs in there and approves your OAuth app, provided they hold the Admin or Billing role in the customer's organization.

Linked billing, which lets customers pay for Claude usage through their own Claude organization, runs on Claude Platform OAuth. It's in beta, and behavior can change.